**Q: A colleague told me the Rocket Lawyer plugin works without any account as long as you have Claude. Is that right?**

No. The Rocket Lawyer plugin for Claude requires a Rocket Lawyer account. The marketplace listing puts it this way: "Requires a Rocket Lawyer account (free to start)." There are two ways to meet that requirement. If you already hold a Rocket Lawyer membership, you can link it. If you have none, the listing says you can create one from within Claude. Once a membership is linked or created, you can get help with your legal matter directly inside Claude, including a connection to Rocket Lawyer's network of attorneys.